The model list for Claude Managed Agents scheduled deployments (beta), which start agent sessions on a cron schedule, has 20 entries. Six are 4.x-generation models: claude-haiku-4-5-20251001, claude-opus-4-5-20251101, claude-opus-4-6, claude-opus-4-7, claude-opus-4-8 and claude-sonnet-4-6. The remaining fourteen are claude-fable-5, claude-fable-5-1, claude-fable-5-2, claude-mythos-preview, claude-mythos-5, claude-mythos-5-1, claude-mythos-5-2, claude-opus-5, claude-opus-5-5, claude-opus-5-6, claude-sonnet-5, claude-sonnet-5-5, claude-sonnet-5-6 and claude-haiku-5-5.